# Questions about taking a custom skill from directory to agent

These answers apply to Claude Managed Agents (beta) with the Anthropic Python SDK, on platforms that use the Skills API. Amazon Bedrock agents get skills from folders instead.

**What has to be in a custom skill?**
A custom skill, meaning domain expertise you author for an agent, is a directory with a `SKILL.md` file and whatever supporting files go with it. You can upload it to the workspace zipped or file by file.

**How do the upload and the agent connect?**
Creation returns a `skill_*` ID, and the agent's `skills` array refers to that ID:

```python
import anthropic
from anthropic.lib import files_from_dir

client = anthropic.Anthropic()

skill = client.skills.create(
    files=files_from_dir("example_skill"),
)

agent = client.beta.agents.create(
    name="Financial Analyst",
    model="claude-opus-5-6",
    system="You are a financial analysis agent.",
    skills=[
        {"type": "anthropic", "skill_id": "xlsx"},
        {"type": "custom", "skill_id": skill.id, "version": "latest"},
    ],
)
```

The upload is made with `client.skills.create`, and the agent, here on `claude-opus-5-6`, with `client.beta.agents.create`. Besides `skill.id`, the created skill exposes `skill.latest_version_id`.

**Why was `xlsx` never uploaded?**
It is Anthropic's pre-built Excel skill, which every workspace already includes.

**Does zero data retention (ZDR) cover this?**
Managed Agents skills fall outside ZDR eligibility, apart from self-hosted Managed Agents under Legacy ZDR. Because sessions are stateful, their transcripts persist up to the point when you delete them.